**Hash first, parse second**

Order matters when an AI security server authenticates an Inference hooks request (Claude Enterprise only): compute the HMAC-SHA256 on the untouched body before anything parses or re-encodes the JSON. The input is the `webhook-id` value, a dot, the `webhook-timestamp` value, another dot, then those bytes. In Python, where `body` is the raw `bytes`:

```python
payload = f"{message_id}.{timestamp}.".encode() + body
```

One match is enough, provided the comparison is constant-time. The candidates are space-separated `v1,<base64>` values in the `webhook-signature` header.